**Q: I keep seeing Tavily in the Claude marketplace and assumed it was only a search engine wrapper. Is that all it does?**

Search is only one part of it. Tavily's listing in the Claude marketplace describes Tavily as "One API for search, extraction, and research," so pulling content from the web and doing research sit alongside search under the same interface. The listing also claims that Tavily is built for the accuracy, speed, and security that production agents require. That second statement is the listing's own claim about the product; the listing gives it as a description and does not attach figures or benchmarks to it.